**Q: So when a manager clicks Approve in Zoom's ERP chatbot sample, that comes through as `bot_notification`, like a typed command would?**

No, the click arrives as the `interactive_message_actions` event. In zoom-erp-chatbot-sample, as the Zoom plugin's Team Chat samples reference shows it, the approval buttons have values of the form `approve_${expenseId}` and `reject_${expenseId}`. The handler reads `payload.actionItem.value` and splits it on the underscore to get the decision and the expense ID. It then updates the ERP record with `updateERPStatus` and sends a confirmation to `payload.toJid` with `sendConfirmation`.

```javascript
case 'interactive_message_actions': {
  const action = payload.actionItem.value;
  const [decision, expenseId] = action.split('_');
  
  await updateERPStatus(expenseId, decision);
  await sendConfirmation(payload.toJid, decision);
}
```